**Summary or notes for a coding agent's activity feed?**

*Our coding agent on the Claude API edits files and runs tests in a loop. For its activity feed I was going to copy the thinking summary setup from our chat product. Good idea?*

There's a closer match for agents. The thinking configuration's `display` field, which controls what streams while the model thinks, can carry short progress notes that the model writes between tool calls. Those notes are the option aimed at an agent interface, whereas the readable summary is aimed at chat.

Only some Claude models write such notes, so confirm support for yours in the thinking documentation. If it lacks them, your application can cover the same gap with a status line naming the tool currently running.